**Q: What does the Compliance API tell me about each Compliance Access Key, and could I recover a lost secret from it?**

The secret value is never returned, so it can't be recovered this way. The `api_keys` array in the effective organization settings response (`GET /v1/compliance/organizations/{org_uuid}/settings`) gives descriptive fields only. An entry looks like this:

```json
{
  "type": "compliance_api_key",
  "id": "apikey_01Hx7k2mP9nQ4rS6tU8vW0xY",
  "name": "Compliance Export Key",
  "scopes": ["read:compliance_activities", "read:compliance_org_data"],
  "is_active": true,
  "created_at": "2026-03-14T09:30:00Z",
  "created_by_id": "user_01Jz3a4bC5dE6fG7hI8jK9lM",
  "expires_at": null
}
```

`created_by_id` holds the ID of the user who created the key and may be `null`, so make that field nullable in your parser.